An account planner at a cosmetics agency is scouting short-video creators for a campaign, and her director asks where the numbers in her shortlist would come from.

She is considering the vidIQ connector for Claude. Its marketplace listing says it can discover public Instagram profiles and reels, and that it can search Instagram and TikTok outlier content and creators. The Instagram discovery is described for public profiles.

The listing also answers the director's question. Data for Instagram and TikTok comes from a mix of third-party sources and vidIQ's own first-party collection. On Instagram specifically it states: "Instagram data is not sourced through Meta's official API." An accurate note on her shortlist would therefore credit third-party sources and vidIQ's own collection for both platforms, and would not describe the Instagram figures as coming from Meta's official API.